Cowork does not export OpenTelemetry events on its own. Until an admin supplies the address of a collector, no events about prompts, API requests, tool usage, or errors are sent through this monitoring feature. The setting that turns the export on is the OTLP endpoint, which Team and Enterprise admins fill in from **Organization settings > Data and privacy**. After saving it, start a new Cowork session, because settings are read at session start.